**Q: If git can't read the repository while continuing a Claude Security scan, surely Claude just adds a `safe.directory` entry for that one command?**

No. The continue-scan recipe of the Claude Security plugin for Claude Code tells Claude never to add a `safe.directory` entry, "not even for one call". The recipe's reason is that the entry makes git apply that directory owner's `.git/config`, which can run commands. Claude may name the option to you, but only with the words "if you trust that owner". When git fails during the commit check, the recipe instead has Claude tell you what git printed, say that `/claude-security continue the scan` works again once git can read the repository, and stop.